Employees at a property management company complain of hearing twice about the same decision. The HR portal messages them when their ask for more Claude spending is answered, and an email from Anthropic arrives as well.

The portal acts through the Spend Limits API, available to Claude Enterprise organizations only, where each ask is a spend limit increase request. By default, Anthropic emails the member when their request is approved or denied. When an organization's own system already notifies the member, the developer can pass `suppress_notification: true` to stop that email.

The option works on both decision endpoints:

```text
POST /v1/organizations/spend_limit_increase_requests/{id}/approve
POST /v1/organizations/spend_limit_increase_requests/{id}/deny
```

With `suppress_notification: true` on each call, the portal's message is the only one sent. Any call that leaves it out keeps the default email.